Nonconformance is always measured against a requirement, so a report that cites none cannot move down the chain. A null `requirement_cited` with `requirement_not_locatable` set to true stops the work and sends a pointer back to `ncr-writeup`, which wrote the report. The same null with the flag set to false also stops it, this time because the producing skill broke its own rule. Both outcomes are what the NCR (nonconformance report) contract prescribes for the `root-cause-capa` skill in the claude-for-manufacturing plugin, found in the anthropics/claude-plugins-official repository.